**Model improvement privacy settings: which Claude products the steps cover**

Anthropic's Privacy Center instructions for changing model improvement privacy settings, the controls over whether Anthropic may use a person's data to improve Claude, are written for consumer products. These include Claude Free, Claude Pro and Claude Max. The same instructions hold when an account on one of those plans uses Claude Code. Commercial products, such as Claude for Work and the Anthropic API, fall outside these instructions, and Anthropic covers them separately.